**Q: A friend on a personal plan told me to flip "Use the internet while making files" so Cowork could install packages. I'm on my company's Team plan, so do I just change it myself the same way?**

A: No. On Team and Enterprise plans, your admin sets network access for Cowork shell commands for the whole organization, in **Organization settings > Capabilities**. The controls also have different names there:

| Individual plans | Team and Enterprise |
| - | - |
| **Use the internet while making files** | **Allow network egress** |
| **Which sites to allow** | **Domain allowlist** |
| **Add a website** | **Additional allowed domains** |

Use the right-hand names when you ask your admin. If your organization deploys Claude Desktop with its own model provider, the admin's list of allowed hosts replaces these settings.